**Q: I'm a nurse trying out the clinical-note-extract skill from anthropics/healthcare. If a note has an obvious medical mistake, I assume Claude will quietly correct it using what it knows. Right?**

A: No, the skill tells Claude the opposite. Before reading, Claude is to restate to itself (not to the user) that "the note is the only source of truth." Clinical knowledge from training is not admissible. When a note says something medically wrong, clinical-note-extract directs Claude to extract it as written. The rule works in the other direction too: if the note leaves out something that Claude "knows," the value for that variable is `null` instead of being filled in from background knowledge.